**Q: I've subscribed to video in my Zoom Windows app, but where do the frames actually show up? Is there a callback I'm supposed to write?**

Frames arrive in `onRawDataFrameReceived(YUVRawDataI420* data)`, a method of your raw video delegate. In the Zoom Meeting SDK for Windows, that delegate is a class derived from `IZoomSDKRendererDelegate`, and an instance of it is passed to `createRenderer`. The example in the Zoom plugin's zoom-meeting-sdk-windows skill overrides three methods:

```cpp
class ZoomSDKRendererDelegate : public IZoomSDKRendererDelegate {
public:
    void onRawDataFrameReceived(YUVRawDataI420* data) override {
        if (!data) return;
        // handle the frame here
    }

    void onRawDataStatusChanged(RawDataStatus status) override {
        std::cout << "Raw data status: " << status << std::endl;
    }

    void onRendererBeDestroyed() override {
        std::cout << "Renderer destroyed" << std::endl;
    }
};
```

The frame handler returns early when `data` is null. The other two overrides, `onRawDataStatusChanged` and `onRendererBeDestroyed`, only print a message in the example.